# Troubleshooting: MCP tools and the context window in Claude Code

**Symptom: tools from connected MCP (Model Context Protocol) servers are not loaded at the start of a session.**

The likely cause is MCP tool search auto mode, which Claude Code 2.1.7 (January 14, 2026) turned on by default for all users. Under that mode, once MCP tool descriptions exceeded 10% of the context window, they were deferred automatically and discovered through the MCPSearch tool instead of being loaded upfront. The purpose was lower context usage for people with many MCP tools configured. The same release provided an opt-out: add `MCPSearch` to `disallowedTools` in settings.

**Symptom: 10% is the wrong trigger point for a project.**

Two days later, version 2.1.9 (January 16, 2026) introduced the `auto:N` syntax for the auto-enable threshold. N is a percentage of the context window, from 0 to 100, so `auto:20` expresses a 20% threshold.

**Symptom: @-mentioning an MCP server does not switch it on or off.**

Version 2.1.6 (January 13, 2026) removed that ability and named a slash command as the replacement:

```text
/mcp enable <name>
```

**Symptom: it is hard to tell how full the context window is while tuning these options.**

Status line input, the data that Claude Code supplies to a status line, gained two fields in 2.1.6 to make context display easier: `context_window.used_percentage` and `context_window.remaining_percentage`.

Run `claude --version` first, since each behavior above arrived in a specific version.